**Q: Can I bump effort from low to high mid-conversation when a hard case arrives, or does that wipe my prompt cache?**

On the Claude API's 5.5 models you can keep the cache. Append a system message with empty content and the new effort level. In Python, the Claude Cookbook sends it with a beta flag and leaves the top-level effort unchanged:

```python
history.append({"role": "system", "content": [], "output_config": {"effort": "high"}})
extra = {"betas": ["mid-conversation-output-config-2026-07-01"], "output_config": {"effort": "low"}}
```

Changing the top-level `output_config.effort` instead invalidates cached messages. The per-message form works on all 5.5 models with adaptive thinking, where the model decides how much to think. It does not work with Haiku 5.5's thinking off or with Sonnet 5.5's `between_tools`.